**`disabledBuiltinTools` and MCP App widgets**

`disabledBuiltinTools` is a configuration key of Claude Desktop on 3P in which an administrator can list an MCP tool by a name of this form:

```
mcp__<server>__<tool>
```

A tool listed there counts as blocked by the organization. If the MCP App (interactive widget) of a local MCP server that a user added tries to call that tool, Claude Desktop refuses the call. The key is one example of a wider rule: the app refuses a widget's call to any tool that the organization's settings block.